Two Spend Limits API endpoints write a per-user override (a cap for one Claude Enterprise member), and they differ in how they handle an increase request, a member's request for a higher limit.

| Endpoint | Writes the override | Pending request |
| --- | --- | --- |
| `POST /v1/organizations/spend_limits` | Yes | Left untouched |
| `POST /v1/organizations/spend_limit_increase_requests/{id}/approve` | Yes | Resolved in the same call |

Both are `POST` endpoints, so each requires an Enterprise Admin API key carrying the `write:spend_limits` scope. Neither is available to Claude Platform (Claude Console) organizations.